**Decision guide: giving a Claude Managed Agents agent access to MongoDB**

The MongoDB Atlas cookbook in anthropics/claude-cookbooks walks through three connection paths in its Section 1. The README of its self-hosted sandbox offers guidance on where the database connection string, `MONGO_URI`, should live. That string is the user's own secret, not Anthropic's.

**If the agent runs in a cloud sandbox,** keep the credential on the host behind a custom tool. According to the README, a cloud sandbox has no environment-variable or vault channel for a database secret.

**If the agent runs in a container you build and run,** the URI can be passed as a normal environment variable. The README calls this the self-hosted advantage: the value never reaches the control plane or the session event history. Path B of the cookbook takes this route with the image in `managed_agents/mongodb_on_cma/self_hosted_sandbox/`, which includes `python3` and `pymongo` so that the `bash` tool can run queries.

**If you choose the self-hosted route, decide how much you trust the task.** The agent's `bash` runs inside the container, so the agent is able to read `MONGO_URI`. The README considers that fine for a trusted task. For least privilege, it recommends replacing the built-in toolset with your own worker tool that exposes a narrow `mongo_query(...)` in place of the raw URI.

**If you prefer the MongoDB shell to Python,** add `mongosh` to the image from MongoDB's apt repo and call `mongosh "$MONGO_URI" --eval '…'`.

**If you want a self-hosted sandbox that is not tied to this notebook,** look in the claude-quickstarts repository under `managed-agents/self-hosted-sandboxes`, which holds the general-purpose demos for Docker and five cloud providers.